**`thinking` values and the model behind the request**

`thinking` is where a Claude API request sets up Claude's thinking, the reasoning done before an answer. What a given value does depends on the Claude model handling the request. Some models leave thinking off until the field is set. A model that has only extended thinking, which is deprecated, rejects adaptive thinking with a 400 error:

```text
adaptive thinking is not supported on this model
```

The fix is to move to a model with adaptive thinking, or to use extended thinking until then.